The Common Room watchlist skill limits what Claude writes back to Common Room. Claude writes only the rows the seller picks, and only after the seller approves what will be written. Afterward it reports what was written and anything that was rejected, giving the reason. The skill is part of the partner-built Common Room plugin in anthropics/knowledge-work-plugins.